**Fallback credit token: how its retry must be sent**

A fallback credit token comes from a request made without Resumable Messages, the Claude Platform beta for resuming turns. Its retry therefore has to be sent without `resumption` too. When a request has a fallback credit token and no resumption token, the Claude API signals it with a 400 `invalid_request_error` whose `error.details.error_code` is `resumption_token_required`. Removing `resumption` from the retry is the fix in this case.